**Admin here. Does Claude's Zoho CRM connector touch modules, fields and layouts, or only the data?**

It handles structure as well as data. The customization capability in the connector's Claude marketplace listing covers three areas. First, Claude can create custom modules and custom fields. Second, it can adjust the properties of a field, with the label and the required status given as examples. Third, it can manage page layouts, which includes activating or deactivating them. A request to relabel a field and make it required falls within this capability, as long as your Zoho CRM role and permissions allow the change.